**Getting a real token number for a browser use request**

*"About 6,600" isn't precise enough for me. Where's the exact figure, and can I see it before sending?*

There are two places to look, one after the request and one before. Once a Messages API request that includes the browser use tool (`browser_toolset_20260801`) has run, the `usage` field of the response reports its exact token count. Ahead of time, the token counting endpoint gives you an estimate. The approximate 6,600 describes only the toolset definition overhead with default members, and it changes if you enable optional member tools or disable some with `configs`. Use token counting for planning and the response `usage` for the actual number.